**Moving `<session-id>.jsonl` to another host**

`~/.claude/projects/<encoded-cwd>/<session-id>.jsonl` is the file holding a Claude Agent SDK session, where `<encoded-cwd>` is the absolute working directory with non-alphanumeric characters replaced by `-`. To resume on a new host, persist this file from the first run, restore it inside any directory under `~/.claude/projects/` there, and only then call `resume`. Any such directory works because Claude Code searches beyond the current project directory for the ID. Before v2.1.223, the lookup covered only the current project directory and its git worktrees, and SDK versions bundling an older CLI still work that way.